**Handling an absent field without guessing**

A missing field in Claude for Manufacturing must never pass as a zero, an empty list or a clean result, a principle set down in `absent-is-not-zero.md`. Guessing and defaulting silently are both ruled out. Each field in a handoff contract instead tells the consuming skill how to respond to its absence: stop and name both the field and the skill that should supply it, continue while stating the limit in words, or say nothing because the field is genuinely additive. These three behaviors, the only ones allowed, are named Required, Degrades and Optional.